Redlining several contracts in a folder, doing due diligence ahead of board presentations, and folding deep research into a first-draft memo are all jobs made of many steps. Anthropic uses these three to illustrate where its model Claude Fable 5 is especially effective. The company says the model can run such workflows by itself over extended periods, testing and evaluating what it produces as it goes.